An architecture firm's internal tool hands an agent a materials spreadsheet and the repository holding its cost formulas. The developer has been planning a watcher that would scan each run for signs that an input was missing.

Claude Managed Agents reports that problem earlier. Files, GitHub repositories and memory stores are attached to a session as resources, and resources are resolved while the session is being created. A bad `file_id` or an unreachable repository surfaces on the create call and not in the middle of a run. In TypeScript:

```ts
const session = await client.beta.sessions.create({
  agent: agent.id,
  environment_id: envId,
  resources: [
    { type: "file", file_id: file.id, mount_path: "/data.csv" }
  ],
});
```

Here `file.id` comes from an earlier Files API upload. The error handling for bad inputs belongs around this call, where the tool can tell the user at once which job could not start.